Start with the shared drive, cross-reference against the CRM, then fill gaps with web search: that is an order a research skill might give Claude, in an illustration from Anthropic's article "Extending Claude's capabilities with skills and MCP servers" (December 2025). For meeting prep, the order might run from the project page to previous meeting notes to stakeholder profiles. Both examples show a skill encoding institutional knowledge about where to look when combined with Model Context Protocol (MCP) connections, a benefit Anthropic calls clear discovery.